Product managers and designers at Atlassian built prototypes, committed small code changes and created custom internal apps during a pilot aimed at non-technical teams. The tool they used was Claude Code. Anthropic's Atlassian case study, which calls the pilot recent, says it extended a tool that already sees heavy use across Atlassian's engineering organization for the company's internal coding work.